**Q: During risk analysis in Anthropic's scientific-problem-selection workflow, what am I supposed to be looking up in papers?**

That search is Literature Integration Point 2, part of Phase 3 (Risk Analysis) in the complete workflow that Skill 9 of the Bio-Research plugin's scientific-problem-selection skill describes. It has four tasks. You search for technical precedents, which tell you whether the method has worked before. You find biological evidence on what is known about your system. You identify benchmarks, such as success rates and effect sizes. Finally, you assess whether the project's timeline is realistic.